**What is the piece in the email-agent demo that keeps track of actions and runs them?**

That is the `ActionsManager` class in `ccsdk/actions-manager.ts`, written in TypeScript and defined by the Actions Specification (v2) of the email-agent demo in the anthropics/claude-agent-sdk-demos repository. Actions are one-click operations in the chat interface. A template is a reusable definition with a handler function, and an instance is a template filled in with parameters by the chat agent. The manager loads templates, stores instances, executes them and logs each execution.

Its state lives in two in-memory Maps:

```typescript
private templates: Map<string, {
  config: ActionTemplate;
  handler: Function;
}> = new Map();
private instances: Map<string, ActionInstance> = new Map();
```

`templates` is keyed by template ID, and `instances` is keyed by instance ID.